Section 9.4.6, Planned Interim Analyses, of the FDA clinical protocol template in the clinical-trial-protocol skill of Anthropic's anthropics/healthcare repository is filled in if applicable and otherwise noted as not-applicable. It asks for the types of statistical interim analyses and halting guidelines (if any) that are proposed, including their timing. The protocol should describe who performs the statistical analysis and who reviews it, and discuss whether they are unblinded and how the blinding will be preserved.